**Q: We reach Claude through our company's Claude apps gateway, which has spend limits. Where can I see my limit from inside Claude Code?**

There are two places, both added in Claude Code 2.1.251 on August 28, 2026. The `/usage` command gained a Spend limit bar, and the status line gained a field named `rate_limits.spend_limit`. Run `/usage` for a visual check, or read `rate_limits.spend_limit` if you want the limit in your status line. Both additions were made for developers in your position: behind a Claude apps gateway that has spend limits.